Once `pip install "anthropic[aiohttp]"` has run, the remaining step is telling the Anthropic Python SDK's async client to send its requests over `aiohttp` rather than the default `httpx2`. That choice is made in the constructor. Create the client in an `async with` statement, keep `await client.messages.create(...)` within the block, and pass `http_client=DefaultAioHttpClient()`.

```python
import os
import asyncio
from anthropic import AsyncAnthropic, DefaultAioHttpClient


async def main() -> None:
    async with AsyncAnthropic(
        api_key=os.environ.get("ANTHROPIC_API_KEY"),
        http_client=DefaultAioHttpClient(),
    ) as client:
        reply = await client.messages.create(
            max_tokens=1024,
            messages=[{"role": "user", "content": "What rhymes with orange?"}],
            model="claude-opus-5-6",
        )
        print(reply.content)


asyncio.run(main())
```